**With a pooled group budget in Claude Enterprise, should I divide the pool by headcount to get each person's limit? And what actually stops someone?**

Don't split it evenly. A pooled budget is one shared monthly amount for a group, and the per-member monthly limit is meant as a guardrail, not an equal share of that pool. Each request a member makes counts against both their own monthly limit and the group's pool. The member is stopped in either of two cases: their own limit runs out, or every pooled budget they can use has been used up. The cutoff isn't exact, since usage can go slightly over a limit before it pauses.